**Generating trial protocols for drugs or devices**

Pharma users who need a protocol for a clinical trial of a drug or a device are the audience for one skill in Claude for Healthcare, Anthropic's plugin in the anthropics/healthcare repository. According to the plugin's README, the protocols it generates are FDA/NIH-compliant. That skill is named `clinical-trial-protocol` and sits at `skills/clinical-trial-protocol`. The same README states that the plugin is provided as-is and is not validated for clinical use.